**`client.beta.agents.create()` comes before any session**

`client.beta.agents.create()` is the required first step for in-code Claude Managed Agents work in Ruby, ahead of session creation. A session needs an agent that already exists, so the agent is created first and the session then points to it. The example assumes `environment` was returned earlier by `client.beta.environments.create`.

```ruby
# 1. Create the agent
agent = client.beta.agents.create(
  name: "Coding Assistant",
  model: :"claude-opus-5-6",
  system_: "You are a helpful coding assistant."
)

# 2. Start a session
session = client.beta.sessions.create(
  agent: agent.id,
  environment_id: environment.id
)
```